A trainer wants to show new staff an automated authorization review using a made-up doctor, and a colleague worries that the shortcut could trigger on a real case.

The prior-auth skill in Anthropic's anthropics/healthcare repository has a demo mode that activates only when two conditions hold together. The provider's NPI number must be a recognized demo NPI, `1234567890` or `1234567893`, and the member ID must match the sample data, `1EG4-TE5-MK72` or `1EG4TE5MK72`. If only the NPI matches, it is treated as real and gets the normal NPPES provider lookup, which prevents accidental demo mode activation in production.

Demo mode skips only that NPPES lookup. It sets `provider_verified = True` and uses the placeholder "Demo Provider, MD (Specialty from request)". All MCP servers must still be connected, and the ICD-10 validation and CMS Coverage search still run.